**After months of weekly scheduled runs, do old Claude agent transcripts expire automatically? And does zero data retention apply?**

They stay until you remove them. Sessions in Claude Managed Agents are stateful resources, and their transcripts persist until you delete them. That includes sessions started by a scheduled deployment, the beta feature that launches an agent's sessions on a cron schedule.

As for zero data retention (ZDR), scheduled deployments are not eligible. A single exception exists: self-hosted Managed Agents under Legacy ZDR. If your setup doesn't match that description, ZDR doesn't cover these runs.